A civic-tech volunteer summarizes city council minutes with Claude Fable 5.2 and has written a small validator for the ordered backups that take over declined requests. It walks the chain link by link, asking whether each model is allowed to follow the one before it.

The Claude API checks a `fallbacks` list differently. Every entry must be a permitted fallback model of the model originally requested, and the preceding entry's own permitted models are never consulted. For Claude Fable 5.2 the set is `claude-fable-5-1`, `claude-opus-5` and `claude-opus-4-8`, so the validator should test each entry against those three IDs and ignore its neighbors.

Access matters as well. A model that the volunteer can't access counts as not permitted, even when it belongs to the set for Claude Fable 5.2, so the validator should exclude such models too.